# Questions from a new Claude Tag admin

**Does anything check what Claude does during a Slack session?**
Yes. Claude Tag sessions run in auto mode, in which a permission checker reviews every action Claude is about to take. The checker can flag an action or stop it.

**Can I keep the checker from stopping a workflow we already approve of?**
Add an auto mode allow rule. Each rule pre-approves one action in the sessions of a scope (a channel, a workspace, or the whole organization), and Claude then carries out that action there without the checker stopping it.

**Does adding a rule switch the checker off?**
No. Actions that the rule doesn't name are reviewed as before.

**What is the risk of a rule?**
From the moment it's added, the actions it names run in every channel the scope covers, and no person approves them as they happen. Keep each rule narrow for that reason.

**Where is the list, and who can edit it?**
Go to **Claude's access > Channels** (`claude.ai/admin-settings/claude-tag?access=channels`) and open the scope's page, choosing **Slack** for the whole organization. **Auto mode allow rules** appears on the **Advanced** tab under **Sessions**, and **Add rule** creates an entry. The admin access that covers the scope's other **Advanced** settings covers this list as well.

**Can we rename the Claude app or give it our logo?**
No rename or rebrand setting exists. The app's name, @-handle, and avatar in Slack are identical across all workspaces. What admins can vary by scope is behavior and access, through settings such as custom instructions, plugins, and connectors.